Forty lines of a Go weather-digest tool do nothing but hunt for a Claude credential: they read one environment variable, fall back to another, and then pass whatever turns up to the client. The Claude API Go SDK does this lookup itself.

Called with no options, `anthropic.NewClient()` resolves credentials from the environment. It can use the `ANTHROPIC_API_KEY` variable, or the `ANTHROPIC_AUTH_TOKEN` variable, or a profile created with `ant auth login`.

```go
import "github.com/anthropics/anthropic-sdk-go/v2"

client := anthropic.NewClient()
```

The weather tool's hand-written lookup shrinks to that one call. A contributor who exports `ANTHROPIC_API_KEY` and another who has signed in through `ant auth login` run identical code. This no-argument form is the preferred one for local development, where a key should not be hardcoded; the explicit `option.WithAPIKey` option is meant only for injecting a specific key.